Suppose a C# service calling `claude-fable-5-1` wants refused requests to go to one particular model. On the Claude API or Claude Models on Google Cloud (Anthropic managed), the only documented platforms, it lists that model on its `client.Beta.Messages` request. The list has to sit inside a constructor call; written as plain brackets, it fails to compile on the request. No separate beta is needed beyond the one shared with the `"default"` form. This is the array form of `Fallbacks` in the Anthropic C# SDK.

```csharp
Betas = ["server-side-fallback-2026-07-01"],
Fallbacks = new([new("claude-opus-4-8")]),
```